"No silent supplement" is a rule in the `research-start` skill of the legal-clinic plugin, found in Anthropic's claude-for-legal repository. It applies when a query to a configured research tool, such as Westlaw or CourtListener, returns few or no results for a specific rule or case. Claude is told to say so and stop. It is forbidden to manufacture citations from web search or from model knowledge to fill out the thin result set without asking first.